**One `aquery` call on LlamaIndex's SubQuestionQueryEngine equals one Claude API request, right?**

No, a single query triggers several. `SubQuestionQueryEngine` splits a question into sub-questions, and the log in the Claude Cookbook recipe (published March 1, 2024) shows the resulting traffic. For "Compare revenue growth of Uber and Lyft from 2020 to 2021", which generated 4 sub-questions, the log recorded six POST requests to `https://api.anthropic.com/v1/messages`:

- one before the sub-questions were listed,
- four more, one alongside each sub-answer,
- one at the end.

By comparison, the recipe's direct queries to a single filing's query engine each logged one request.